Before shipping a sudoku-explainer app, Hana wants a small validation function that catches bad reasoning allowances before they ever reach the Claude API. Her app runs Claude Haiku 4.5 (`claude-haiku-4-5-20251001`) with extended thinking, the deprecated mode in which `budget_tokens` fixes how many tokens Claude may spend thinking.

Two checks cover her case. First, `budget_tokens` has a floor of 1,024. Second, because she doesn't use interleaving (thinking between tool calls), the budget must be strictly smaller than `max_tokens`. Equal values fail as well, so the comparison needs `<`, not `<=`. This fragment passes both checks:

```json
{
  "max_tokens": 4096,
  "thinking": {"type": "enabled", "budget_tokens": 2048}
}
```

A budget of 4096 alongside that `max_tokens` would be rejected, and so would a budget of 512. Each violation comes back as a 400 `invalid_request_error`.